**Coordination in multi-agent systems: centralized, decentralized and structured**

A multi-agent system splits a task among several AI agents and combines their results. Anthropic's guide "Building Effective AI Agents," in its chapter on common architecture patterns, says such systems organize around two fundamental coordination concepts, centralized and decentralized architectures. Each addresses different coordination challenges and use cases.

Centralized systems follow hierarchical patterns. A central supervisor delegates tasks to specialized agents, which creates clear chains of responsibility like those in effective human organizations. These systems go by several names, including supervisory, orchestrator and router patterns. The names represent slightly different permutations of centralized control: some focus primarily on task delegation, others on routing decisions, and still others on full orchestration of agent interactions.

Decentralized systems follow collaborative patterns. Autonomous agents communicate directly, peer to peer, negotiate their roles dynamically, and solve complex problems through distributed intelligence. The terms swarm and federated architecture are sometimes used for them, and they reflect an emphasis on emergent coordination rather than imposed control.

A third idea supports both architectures. Agentic workflows provide structured orchestration for multi-step processes, defining the sequence and the conditions under which agents execute tasks across distributed environments.

The guide locates the core distinction in coordination philosophy, which it states as "centralized control versus distributed autonomy versus structured orchestration." Hierarchical systems embody the first, collaborative systems the second, and agentic workflows the third. According to the guide, organizations frequently combine these patterns to create robust, scalable solutions that match their specific business requirements.